A data analyst is building a table of Claude Code hook runs and wants columns that work for both the start and the finish of each run. She copied a filter for `hook_source = "projectSettings"` from a colleague's inventory query and gets zero rows.

The filter belongs to a different event. On Claude Code's OpenTelemetry events `claude_code.hook_execution_start` and `claude_code.hook_execution_complete`, `hook_source` is either `"policySettings"` or `"merged"`; the `"projectSettings"` value comes from `claude_code.hook_registered`. Both execution events also share `hook_event` (the hook event type), `hook_name` (the full name including the matcher, such as `"PreToolUse:Write"`), `num_hooks` (the number of matching hook commands), and `managed_only`, which is `"true"` when only managed-policy hooks are permitted. Those five attributes make her common columns, and grouping by `hook_name` separates runs by matcher.